# Two halves of an agent app: the assistant-ui quickstart

Anthropic's claude-quickstarts repository contains, under `managed-agents/assistant-ui`, a spreadsheet analyst that lives in a chat window. It is built from two products with separate jobs. assistant-ui is the entire frontend: the composer where the user types, the thread, the sidebar and the tool cards. Claude Managed Agents is the entire backend, with one session per conversation. That session keeps the transcript, executes `bash` with pandas inside a sandbox, and streams each step back as events.

The quickstart's README explains the pairing by saying that an agent app has two halves. A chat UI wants an array of messages to render and callbacks to fire. assistant-ui provides the primitives for that (composer, thread, tool cards, an approval gate) and leaves the runtime to the developer. An agent wants a durable place to think, a sandbox to run code, and a loop that survives the tab closing. Managed Agents provides the session and leaves the surface to the developer.

One file joins the halves. `lib/managed-agents/reducer.ts` is a pure function whose input is a session's event log and whose output is assistant-ui's message model, `ThreadMessageLike[]`. It is applied to stored history and to the live stream alike, which means that a finished chat and one still in progress cannot render differently.

Two assistant-ui runtimes consume the session data. `useExternalStoreRuntime` receives the folded array of messages, and `useRemoteThreadListRuntime` receives the list of sessions and presents it as the sidebar. The app includes no database, and the README gives the reason: "sessions already are one."